With a send-to-user tool, a long-running, asynchronous agent such as one built on Claude Fable 5 can put a message in front of the user exactly as written and keep its turn open. Three kinds of message suit it. One is a deliverable, for example a generated code snippet or a drafted message. Another is a progress update containing specific numbers. The third is a direct reply to a question that the user asked while the agent's loop was running.